Every 18 hours, each device has to be verified, whether by passkey, fingerprint, face, or a fresh sign-in, to stay in a Claude Duet chat that has been used to reach a Mac from a phone. Routines and some other features behave differently in such a chat. All of this follows from an irreversible step that Claude requests on first use of Claude Duet for Mac from the phone: limiting the chat to the user's trusted devices.